The founder of a small accounting software firm is opening a new channel on social media and wonders whether the company should take on a looser personality there than it has in its proposals to finance directors. In the enforcement model of Brand Voice, the Tribe AI plugin for Claude Cowork, the personality should not move at all. The plugin defines voice as WHO the brand is: its personality, values and identity, which can be thought of as the brand's character. Voice never changes regardless of channel, audience or content type. A brand whose guidelines call it confident and direct is confident and direct in a short post and in a long proposal alike. What the founder can change for the new channel is tone, the separate layer that covers formality, energy and technical depth.